Troubleshooting guides for a desktop 3D printer are joined into one long string, separated by rows of dashes, before being sent to Claude. The developer finds it hard to tell where one guide ends, and no guide has a number to refer to.

Anthropic's IT support example of retrieval, where Claude answers from a fixed information set, passes articles in an XML pattern. A `<kb>` tag wraps everything, and each article gets its own `<entry>` holding an `<id>`, a `<title>` and a `<content>` tag. The article's numbered steps go inside `<content>`. There, entry 1 is titled "Reset Active Directory password". The printer guides take the same shape:

```text
<kb>
  <entry>
    <id>1</id>
    <title>Level the print bed</title>
    <content>1. Home all axes
2. Run the leveling routine
3. Print a test square</content>
  </entry>
  <entry>
    <id>2</id>
    <title>Load filament</title>
    <content>1. Heat the nozzle
2. Feed the filament in</content>
  </entry>
</kb>
```